Reviewing who can see what, a developer at an audiobook-recommendation startup searches the team's hand-written IAM statements for anything mentioning audit logs and finds nothing. He concludes that nobody can read the organization's audit trail on Claude Platform on AWS.

The search missed the managed policies. The audit trail is the Activity Feed of the Compliance API, an organization-wide log that includes access transparency events. `GET /v1/compliance/activities` reads it, under the action `ListComplianceActivities`. Every managed policy carrying the `List*` wildcard includes that action, so any principal holding such a policy is authorized to read the feed.

His review should check attached managed policies for `List*` as well. The action is account-scoped, which means statements about it use `Resource: "*"`. The route itself returns an error until the organization sets up the Compliance API.